Independence between judging agents is not guaranteed by giving each one its own thread in Claude Managed Agents (beta). If one agent saves its assessment to a file, a second agent in the same run can open that file, unless its prompt keeps it away from the first agent's files. The cause is the session's shared container and filesystem, which every thread of a dynamic workflow run uses. Prompts lacking this separation are a flaw to look for in the workflow.